**Q: What's the syntax for a hyperlink in a Claude Code status line?**

Use OSC 8 escape codes, the escape sequences that attach a URL to a piece of printed text. Your status line script (the script whose output Claude Code displays at the bottom of the window) prints three parts in order:

1. The opener with the address: `\e]8;;URL\a`
2. The visible text
3. The closer: `\e]8;;\a`

Put together in Bash, a link labelled with a repository name looks like this:

```bash
printf '%b' "\e]8;;${REMOTE}\a${REPO_NAME}\e]8;;\a\n"
```

Here `REMOTE` holds the URL and `REPO_NAME` holds the text people see. The closer has the same shape as the opener but contains no URL. Open the result with Cmd+click on macOS or Ctrl+click on Windows and Linux.